# Welcome note for an engineer taking over SPIRE federation with the Claude API

You now own the setup that lets our services reach the Claude API through Workload Identity Federation (WIF). Each service presents a JWT-SVID, a signed JSON Web Token that SPIRE issues to carry the service's SPIFFE identity.

Begin with what Anthropic does when a token arrives. Our federation issuer is registered in `discovery` mode, so validation has two parts. Anthropic compares the token's `iss` claim with the registered issuers, and it retrieves the JSON Web Key Set (JWKS) through the matching issuer's discovery document.

Both parts rest on a single URL, `https://oidc-discovery.prod.example.com`, which appears in three places:

- SPIRE Server's `jwt_issuer` holds it, and SPIRE copies that value into `iss` on every JWT-SVID.
- The OIDC Discovery Provider, the helper service that publishes the discovery document and JWKS, lists its hostname under `domains`.
- Anthropic has it registered as the federation issuer.

You will notice that our trust domain is a different name:

```text server.conf
server {
    trust_domain = "prod.example.com"
    jwt_issuer   = "https://oidc-discovery.prod.example.com"
    # ...
}
```

That difference is fine. The trust domain scopes the `sub` claim, and the issuer URL tells Anthropic where the signing keys live. The two settings are independent, so their hostnames can differ.

Your most common request will be onboarding a service. A service cannot call the Claude API with a SPIRE identity until it has a registration entry, the record that maps its runtime selectors to a SPIFFE ID. Check for an existing entry first. If there is one, leave it alone and note the SPIFFE ID, because that ID is the value for `subject_prefix` in the Anthropic federation rule. Create an entry only when none exists.